`-32602 Can not found tool: ... in this MCP Server` is a Zoom MCP error listed in the zoom-mcp runbook of the partner-built Zoom plugin for Claude. The runbook names two likely causes: the wrong endpoint surface or the wrong tool name. Its fix is to re-run `tools/list` and use the current tool names for the MCP server that is active.